**Connectors in the Claude Office add-ins**

Connectors in Claude for M365 differ by sign-in path. With a Claude account, connectors such as S&P and FactSet are available. Through a third-party platform (Amazon Bedrock, Google Cloud Vertex AI, Microsoft Foundry or an LLM gateway), connectors are the remote MCP servers that the admin configures. That path has no connector directory, and users can't add connectors of their own. The third-party rules also cover members of an organization that manages the add-in from the Enterprise Admin Console.